**Helm reports failure, server pods report ready. Restoring an older database on self-hosted Claude Managed Agents, Kubernetes. What should I look at?**

Look at the dispatcher's environment key. The dispatcher is the component that manages sandboxes, and its key might be newer than the backup that you loaded. A restore returns environment keys to their state at backup time, so a key created afterward is gone from the database.

This advice applies when the server-only deploy fails even though the servers themselves are ready:

```bash
helm upgrade cma-server kubernetes/server/chart --namespace cma-server -f cma-server-values.yaml --wait
```

Check that key first, before you assume that the server release or the restored data is at fault.